**How a command can still run past a fail-closed Claude Code mod**

A command may go ahead even though a mod's guard was set up to block it on failure. This happens when two things go wrong in turn: the guard fails before calling `next`, and then its `.catch` error handler also throws or runs out of time. Claude Code responds by skipping the hook, just as it does for a hook with no handler. Slow work in the handler is risky because the `.catch` handler gets a separate, shorter time limit.